**Async tools: two places where a false result can appear**

Async tools on the Claude Messages API leave a call open with `status: "running"` until the application sends its result. During that time Claude sometimes accepts other text as the result. One place is another tool's output, and the API can't prevent that mistake. The second is outside text inside a `user` message, for example a relayed message or a log that a user pastes. Sending results only in `tool_result` blocks doesn't rule out the second case.